**Q: One of our issuers serves its keys over TLS with a custom certificate authority. Which fields in `anthropic_federation_issuers` show where the keys are fetched from and which CA is used?**

Two nested attributes under `jwks` cover this in the Anthropic Terraform provider's `anthropic_federation_issuers` data source. JWKS (JSON Web Key Set) refers to the issuer's signing keys.

In `jwks.discovery`, the `discovery_base` string is set when the discovery URL differs from the issuer's `issuer_url`. In `jwks.explicit_url`, the `url` string is the JWKS endpoint.

Both of them also include `ca_cert_pem`, an optional custom CA in PEM format used for TLS verification of the JWKS fetch. Every one of these fields is read-only in the data source.